**So I hand my CA to the setup component and it registers it for me? This is an MCP tunnel on Claude Enterprise.**

No. The tunnel stack's setup component creates and adds the certificate authority (CA) only under the setup token option, where it does both jobs. Once you supply your own certificates, the work is split between people. You create the CA first, and then an Owner adds it in claude.ai. "Owner" here covers both the Owner and Primary Owner roles.

That order is the same whether you choose "your own CA" or "your own server certificate." If you don't hold one of those roles yourself, plan for an Owner or Primary Owner to handle the claude.ai step after the CA exists.